**Q: I'm running Claude Science in Anthropic's cloud. Do I have to install pandas and SciPy myself? And what about R, or a library that isn't there?**

You don't need to install those two. In the cloud, NumPy, pandas, SciPy, Matplotlib, and other common scientific packages are ready to use. If you want to know whether a particular package is present, ask Claude in a chat.

R and additional packages both depend on one setting. Turn on **Use the internet while making files** to use R or to install more packages. Some accounts show the same setting as **Allow network egress**. If you're on a Team or Enterprise plan, an Owner controls it, so ask them if it's off.